**Why some devices prompt for consent and others don't**

Two devices can receive the same response from a bootstrap server (an endpoint that supplies Claude Desktop configuration), and only one may show **Apply settings from your organization?**. Unless `trustBootstrapDelivery` is set, the difference lies in where each device got `bootstrapUrl`. A local configuration file or user-scope registry policy leads to the prompt. Machine-scoped device management leads to silent trust, since an admin has already decided for the whole device. That channel is a configuration profile on macOS, `/etc/claude-desktop` on Linux, and `HKLM` policy on Windows.